**Q: What has to be in place before I hook up SSO in Claude for Government? None of our current tenant admins has an address at a domain we've verified.**

Two things are required to connect single sign-on: the tenant must have a verified domain, and it must have a tenant administrator whose email address is at a verified domain. You meet the first condition but not the second. To fix that, add a tenant administrator by email address, choosing someone whose address is at one of your verified domains. Have that person sign in before you connect single sign-on. After that you can register Claude for Government in your identity provider and enter the SAML or OIDC details on the Identity and access page.